**Where to find sample code for URL mode elicitation**

Developers looking for TypeScript code covering both the client and the server side of URL mode elicitation, in which an MCP server sends the user to a browser URL, can follow the reference implementation named in Model Context Protocol proposal SEP-1036. That proposal, created 2025-07-22, is Final and does not reflect later protocol changes. It points to a comparison with the modelcontextprotocol/typescript-sdk repository that shows the work in ArcadeAI's `mcp-typescript-sdk`, on the branch `feat/url-elicitation`.